**Q: I'm new to webhooks on the Claude API. How do I see every webhook our organization has set up, including the ones in our workspaces?**

One call gives you part of that, but not all of it. The beta Claude API endpoint `GET /v1/organizations/webhooks`, called List Organization Webhook Endpoints, returns the webhook endpoints that belong to the organization itself. An organization webhook endpoint is owned by the organization rather than by one of its workspaces, and endpoints that belong to a workspace are left out of this list. If a teammate created a webhook endpoint under a workspace, don't expect it in the results. Send the header `anthropic-beta: webhooks-2026-10-07` with the request, and note that Anthropic has to turn organization webhook endpoints on for your organization first.